Missing citations in an agent's output are expected behavior when search results go through Claude's Managed Agents. A developer building a product FAQ agent can return `search_result` blocks (passages tagged with a source and title) from a tool, enable citations on every one with `"citations": { "enabled": true }`, and still find no citation data in the replies. The reason is that `agent.message` events in Managed Agents don't include citations.